Checking that a single Model Context Protocol resource exists, how large it is and its last-modified value need not require downloading its content, according to the plan of the Filesystems Working Group. That group's charter sets out to define such a body-free metadata read alongside three write operations on Resources: create, update and delete. In the charter, which describes specification work still to be done, the metadata read is called `stat`.